`claude gateway` is the command that starts the Claude apps gateway, and the container runs it with the path to its config file:

```bash
claude gateway --config /etc/claude/gateway.yaml
```

The config file is mounted read-only, and secrets are supplied as environment variables. Once running, the gateway listens on the port given by `listen.port`, whose default is `8080`.